**Decision guide: four choices in the session-report skill**

The session-report skill, part of Anthropic's `claude-plugins-official` repository, directs Claude to turn Claude Code transcripts into an HTML usage report. A bundled analyzer, `analyze-sessions.mjs`, produces JSON, and a bundled template displays it. Four decisions along the way have set answers.

**Which period does the report cover?**
- With no range from the user, the window is the last 7 days, passed as `--since 7d`.
- When the user supplies a range such as `24h`, `30d` or `all`, Claude honors it.
- For all-time usage, the analyzer runs without `--since`.

**Which tool changes the report file?** The file begins as a timestamped copy of the template in the current working directory, where `<skill-dir>` is the folder containing `SKILL.md`:

```sh
cp <skill-dir>/template.html ./session-report-$(date +%Y%m%d-%H%M).html
```

Edit is the tool for changing this copy, and Write is ruled out. The stated purpose is to keep the template's JS and CSS intact.

**Does the JSON need trimming?** Trimming applies if the JSON is larger than 2MB. In that case the `top_prompts` list is reduced to 100 entries and the `cache_breaks` list to 100 before the data is embedded, although both should already be capped.

**Which class does a finding get?** Findings are the one-line observations that Claude adds to the page, and each carries one of three classes.

| Kind of finding | Class | Color |
|---|---|---|
| Waste or an anomaly | `.take bad` | red |
| A healthy signal | `.take good` | green |
| A neutral fact | `.take info` | blue |